The `Connected tools` line in the business context of Anthropic's small-business plugin stores product names only. A registration name, meaning the plugin-prefixed form Cowork creates such as `small-business:trello`, is kept out of it so that a later skill never inherits one. The plugin's connector-neutrality file applies the same standard to anything the owner reads: text names the product, "Trello," and never the registration.